Nothing in a C# file has to mention a secret for a Claude API call to authenticate on a developer's machine. Credentials can sit in the environment: the `ANTHROPIC_API_KEY` variable, the `ANTHROPIC_AUTH_TOKEN` variable, or a profile left by `ant auth login`. The Anthropic C# SDK picks them up when no options are passed at construction, which avoids hardcoding a key and is why local development should favor this line:

```csharp
AnthropicClient client = new();
```